**The GKE add-on won't admit sandbox pods that carry kubelet-issued credentials. How do self-hosted Claude Managed Agents sandboxes authenticate there? Some one-time code?**

They use a nonce, a random value made for one sandbox alone, but it is not single-use. Because the GKE add-on's admission policy bans every kubelet-issued credential in a sandbox pod, the `cma-dispatcher` pod creates the sandbox itself and puts the nonce in a Kubernetes Secret. Only the `fetch` container, which proves the pod's identity and receives the session's work secret, reads that Secret.

The dispatcher accepts the nonce however many times it is presented, within two limits: the sandbox must still exist, and the request must come from the address of that sandbox's running pod.